Project rules, managed policy files, `CLAUDE.local.md`, `~/.claude/CLAUDE.md`, and `AGENTS.md` files that serve as project instructions normally arrive in a new Claude Code subagent's context, just as they do in the main conversation's. Three built-in agents start without them: Explore, Plan, and `web-fetch`. For other non-fork subagents, unless `omitClaudeMd` is set in the definition, startup includes each level of this set, the CLAUDE.md hierarchy.